**`Usage` in the TypeScript Agent SDK**

`Usage` holds token usage statistics in the Claude Agent SDK for TypeScript, and it is the same type as `BetaUsage` from `@anthropic-ai/sdk`. Only `input_tokens` and `output_tokens` are guaranteed numbers. Each of the other ten fields can be `null`, including the nested `cache_creation` object.

```typescript
type Usage = {
  input_tokens: number;
  output_tokens: number;
  cache_creation_input_tokens: number | null;
  cache_read_input_tokens: number | null;
  cache_creation: {
    ephemeral_5m_input_tokens: number;
    ephemeral_1h_input_tokens: number;
  } | null;
  server_tool_use: BetaServerToolUsage | null;
  service_tier: "standard" | "priority" | "batch" | null;
  speed: "standard" | "fast" | null;
  inference_geo: string | null;
  iterations: BetaIterationsUsage | null;
  output_tokens_details: BetaOutputTokensDetails | null;
  fallback_credit: BetaFallbackCreditUsage | null;
};
```